**Same field name, different ID prefixes**

*Confused reader:* In one transcript I see `tool_use_id` holding `toolu_abc123` in one place and `srvtoolu_xyz789` in another. Bug in my logging?

*Answer:* Your logging is fine. Programmatic tool calling on the Claude API, where Claude's code calls your tools via code execution (`code_execution_20260120` or later), uses that field for two separate pairings:

| Block | Written by | `tool_use_id` points to |
| --- | --- | --- |
| `tool_result` | you | the `toolu_...` ID of the programmatic `tool_use` block |
| `code_execution_tool_result` | the API | the `srvtoolu_...` ID of the code execution call |

So you answer each individual tool call with its `toolu_...` ID, while the final block reporting the script's output refers back to the code execution call as a whole.